**Answering "is this one okay to install?" once**

Every week, analysts at an insurance broker message the platform engineer, Tomás, with links to small programs that connect their AI application to other tools. He judges each link by instinct and gives inconsistent answers.

The programs are local Model Context Protocol (MCP) servers, and an organization managing them should define approved sources. Tomás publishes two things. The first is a short allowlist of vetted servers, each with a pinned version. The second is the set of criteria a new server must meet to join the list:

- an identifiable publisher
- readable source
- provenance metadata
- an SBOM (software bill of materials, a list of the components the server is built from)

He also makes the approved path easier than the unapproved one. That matters because users install MCP servers the way they install editor extensions, usually without asking an administrator first.